Working from habit, a developer adding document support to a wedding-planning app types `New`, then `Create`, while trying to send a seating chart to Claude from Go. Neither name is the right one.

Storing a file for later use in message requests is the job of the Claude API's Files API. In the Claude API Go SDK, its upload method is `client.Files.Upload`, and the parameters go in a struct named `anthropic.FileUploadParams`. The Files API is out of beta, so the call needs no beta header, provided the project uses Go SDK 1.65.0 or later.

```go
chart, err := os.Open("seating.txt")
if err != nil {
    log.Fatal(err)
}
defer chart.Close()

meta, err := client.Files.Upload(ctx, anthropic.FileUploadParams{
    File: anthropic.File(chart, "seating.txt", "text/plain"),
})
```

The returned `meta.ID` identifies the seating chart in later requests.